A small logistics company has a bot that drafts delivery-delay notices with the Claude API. The developer is about to invent a fake employee with a shared mailbox and password, just so the bot has an identity of its own.

A service account is the right tool. It is a named, non-human identity inside an Anthropic organization, with an ID of the form `svac_...`, and it lives at the organization level. A service account differs from a human user in having no email, no password, and no Claude Console login, so the mailbox is unnecessary. It is the principal, meaning the acting identity, behind two kinds of credential: a service account key, and a federated token obtained through Workload Identity Federation. The developer can create one account named for the bot and have the bot authenticate as it with either kind.